An admin at a travel-itinerary startup tries to sign in from her terminal to manage the Claude Console organization. Her `ant auth login --profile admin --admin` command fails with `This organization doesn't allow signing in without an API key`.

The `ant` CLI has a fallback for this error. She reruns the sign-in commands and swaps the `--admin` flag for `--scope "org:admin"`:

```bash
unset ANTHROPIC_API_KEY
ant auth login --profile admin --scope "org:admin"
export ANTHROPIC_AUTH_TOKEN=$(ant auth print-credentials \
  --profile admin --access-token)
```

The two flags differ in what the token can do. `--admin` adds `org:admin` to the scopes a sign-in already requests. A token obtained with `--scope "org:admin"` can manage the organization but can't call Claude, so it suits her member and workspace tasks and won't send messages for the itinerary app.